Membership in the `kvm` group is a requirement for Cowork, the longer-agentic-work part of the Claude desktop app on Linux (beta). This command adds the current user, who must then log out and back in:

```bash
sudo usermod -aG kvm $USER
```

Joining is necessary even where `/dev/kvm` already works. Some desktop environments give the logged-in user access to `/dev/kvm` without the group, but Cowork also uses `/dev/vhost-vsock`, a device that only `kvm` group members can open.